A sandbox's network rules on a self-hosted Claude Managed Agents server won't stop an agent from searching the web or fetching a page with the built-in tools. The reason is where those operations run: the inference provider performs them, and your sandboxes are not involved. This applies to both web tools, `web_search` for searches and `web_fetch` for reading pages.